Looking for a special failure message type, the developer of a dog-walking app has been drafting a nested object with codes and categories to tell Claude that a walker lookup broke. The Claude API asks for much less.

A failed tool call is reported in the same `tool_result` block as a successful one. Both have `"type": "tool_result"`, a `tool_use_id` equal to the `id` of Claude's `tool_use` block, and `content`. The `is_error` flag is the only difference. In Anthropic's Python example, with `block` as the `tool_use` block:

```python
# success
{"type": "tool_result", "tool_use_id": block.id,
 "content": json.dumps(result)}

# failure
{"type": "tool_result", "tool_use_id": block.id,
 "content": str(exc), "is_error": True}
```

On success, `content` is the tool's return value serialized as JSON. On failure, it is the text of the caught exception `exc`, and `"is_error": True` is added.